Users of Noor's command-line study helper stare at a blank terminal while Claude Sonnet 5.5 works through hard problems. She would like the reasoning and the answer to appear piece by piece as they are produced.

Streaming works with extended thinking, the feature in which Claude reasons before its final response. In the Anthropic Python SDK she swaps `client.messages.create` for `client.messages.stream`, opened in a `with` statement, and passes the same `thinking` and `output_config` parameters as before:

```python
with client.messages.stream(
    model="claude-sonnet-5-5",
    max_tokens=16000,
    thinking={"type": "adaptive", "display": "summarized"},
    output_config={"effort": "xhigh"},
    messages=[{"role": "user", "content": problem}],
) as stream:
    for event in stream:
        if event.type == "content_block_delta":
            if event.delta.type == "thinking_delta":
                print(event.delta.thinking, end="", flush=True)
            elif event.delta.type == "text_delta":
                print(event.delta.text, end="", flush=True)
```

She keeps `"display": "summarized"` because Claude Sonnet 5.5 defaults to `"omitted"`, which returns empty thinking text. She keeps `max_tokens=16000` because thinking tokens count toward that limit.